**Does the cookbook's vector database re-embed the same query on every evaluation run?**

*I assumed only document chunks were cached and that each search meant another Voyage call.*

Queries are cached too. The `VectorDB` Python class in the Claude Cookbook's Contextual Retrieval guide (September 2024) keeps a dictionary called `query_cache` that maps each query string to its embedding. When `search` sees a string it has already embedded, it reuses the stored vector instead of calling `voyage-2` again, which speeds up repeated searches during evaluation.

The cache is also persisted whenever `save_db` runs. That method serializes it as JSON and pickles it together with the embeddings and metadata:

```python
data = {
    "embeddings": self.embeddings,
    "metadata": self.metadata,
    "query_cache": json.dumps(self.query_cache),
}
```

On the way back in, `load_db` restores it with `json.loads(data["query_cache"])`.